**Address and network failure results of Test connection**

Three **Test connection** results in Claude Enterprise Inference hooks point at the address or network path of the AI security server:

| Result | Meaning |
| --- | --- |
| URL rejected | The URL failed a structural check. Use `https://` on port 443. |
| Private or internal IP | The host is a private or internal IP address, an IPv6 address, or `localhost`. Use a publicly routable host. |
| Transport error | DNS resolution, the TLS handshake, or the connection failed, or the hostname resolves to a private address. |